# Decision guide: adding optional charts to an initiating-coverage report

Task 4 of the initiating-coverage skill, in the equity-research plugin of Anthropic's financial-services repository, requires 25 charts and offers 10 optional ones. Four questions bear on whether to add them.

**How many charts does the report need?** The file `chart_index.txt`, written during Task 4, ends with this note:

```python
f.write("NOTE: Task 5 will embed ALL charts created (25-35) throughout\n")
f.write("the report for visual density (1 chart every 200-300 words).\n")
```

Every chart created will be placed in the report, and the optional ones help reach the density of one chart per 200–300 words.

**Which subject needs more coverage?** The choices are these:

- Customers and selling: customer acquisition trends (chart_19), unit economics evolution (20), sales and marketing efficiency (24)
- Product and expansion: product roadmap timeline (21), geographic expansion map (22), R&D investment trends (23)
- Capital and ownership: working capital trends (25), debt maturity schedule (26), ownership structure (27)
- Analyst views: analyst price target distribution (35)

**Will the additions affect the quality check?** Step 6 runs the Python function `verify_charts()`, which makes three checks: whether the four mandatory chart PNG files exist, how many files start with `chart_` and end in `.png`, and how large a sample of the files is. Optional charts raise the count in the second check, whose target is 25–35. All 25 required charts plus all 10 optional ones total 35, the top of the range.

**Can optional charts replace a mandatory one?** They cannot. The function prints "VERIFICATION PASSED - Ready for Task 5" only when all four mandatory charts are present and the total lies between 25 and 35. Any other result prints "VERIFICATION FAILED - Review missing charts".